`_upgraded` marks the database that keeps what clients wrote between a self-hosted Claude Managed Agents backup and its restore. Dropping it cannot be undone, so hold off until you are sure that you don't need those records.

On Kubernetes, a database administrator connected to the `postgres` database runs:

```sql
DROP DATABASE <database>_upgraded;
```

On Docker Compose, run this in the old Compose directory:

```bash
docker compose exec -T postgres sh -c 'psql -U "$POSTGRES_USER" -d postgres -c "DROP DATABASE ${POSTGRES_DB}_upgraded"'
```